To decide which ports to open between a Claude Enterprise MCP tunnel deployment and your MCP servers, look at your routes, because they define the port and protocol for that traffic. The connections happen at runtime. The component making them is the tunnel stack's own proxy, which goes by the name `mcp-proxy`.